**The `actor` and `resolved_by` objects**

`actor` and `resolved_by` are objects inside each request in the example response of List Spend Limit Increase Requests (`GET /v1/organizations/spend_limit_increase_requests`), a beta organization endpoint of the Claude API. Both have the same shape there: `type` is `"user_actor"`, `user_id` is a `user_...` ID, `name` and `email_address` are strings, and `deleted` is a boolean.

```json
{
  "deleted": true,
  "email_address": "email_address",
  "name": "name",
  "type": "user_actor",
  "user_id": "user_01WxYzAbCdEfGhJkMnPqRsTu"
}
```